`ant beta:sessions create` and `ant beta:sessions:events send` are the two commands that the "Agents that remember" workshop uses to run a Claude Managed Agents session with memory. The first creates the session with the memory store object in `$MEM_RESOURCE` attached and prints JSON, from which `jq -r .id` extracts the session ID. The second delivers a `user.message` event to that session. `$AGENT` and `$ENV` are the agent and environment IDs.

```bash
SES_D=$(ant beta:sessions create --agent "$AGENT" --environment-id "$ENV" \
  --title "Recall test (with memory)" \
  --resource "$MEM_RESOURCE" --format json | jq -r .id)

ant beta:sessions:events send --session-id "$SES_D" \
  --event '{"type":"user.message","content":[{"type":"text","text":"What features did they announce at the CMA talk? Give me the go link for my notes."}]}'
```